**New York City's Local Law 144 requires a bias audit every year, not just once, right?**

That's right, according to the AI Governance Currency Watch in the ai-governance-legal plugin of Anthropic's claude-for-legal repository. The file lists Local Law 144 as in force as of May 2026 and describes its requirement as an annual bias audit for AEDT (automated employment decision tools) used in hiring or promotion. Like every entry on that watch list, it is meant to be checked against a current source before anyone relies on it, and for this law the file names the NYC DCWP as the body to verify with. The file's last-verified date is 2026-05-10.